**No Cowork telemetry leaves by default**

A Team or Enterprise organization that has never set up monitoring is not exporting any Claude Cowork events over OpenTelemetry. Being on an eligible plan does not start the stream, because the default is that nothing is sent. Export depends on one admin action: configuring the address of the organization's OpenTelemetry collector, which Cowork's organization settings call the OTLP endpoint.